Marta spends her working afternoons drafting grant applications with Claude, and she dislikes breaking off to pick up her phone whenever she wants to change what her home speakers are doing. She would rather handle the music in the same window where she writes.

The Sonos plugin, listed in the Claude marketplace at claude.com/marketplace/plugins/sonos-mcp, addresses this. Its tagline is "Control your Sonos system," and it lets a person operate their Sonos system directly from Claude. The listing sums up the idea as "All you need to enjoy Sonos, without leaving the conversation." The page carries an "Add to Claude" button, which opens in a new tab. With the plugin added, Marta can manage her speakers from the conversation where her drafting takes place.